A front-end developer named Oskar is building a browser for the prompts offered by a Model Context Protocol (MCP) server. Out of habit he draws buttons labeled 1, 2, 3 and looks for a parameter that would let him ask for "page 3" directly. He cannot find one.

MCP pagination does not use numbered pages. Specification version 2026-07-28 defines an opaque cursor-based approach instead. The cursor is a string token that represents a position in the result set, and "opaque" means the client does not interpret its contents. A value such as `eyJwYWdlIjogM30=` arrives in the `nextCursor` field of a `prompts/list` response, and Oskar's client sends it back unchanged as `params.cursor` to continue from that position. A "load more" button that submits the latest cursor matches this model.